A first-year associate has been handed a citation from an old memo and told to find out what the decision actually says, along with any statutes and commentary on the same point. Summaries will not do, because the partner wants the court's own words. With the Clio plugin added, Claude can search case law, legislation and commentary in Clio Library, and it can read the full text of any decision or statute. The associate asks Claude to search for the issue across those three kinds of material, then asks it to read the complete decision and the relevant statute. The plugin requires Clio Work, and the jurisdictions she can search depend on her plan.